A public library is cleaning its catalog and wants Claude to write a script that calls the library's own ISBN lookup tool for 2,000 books. The developer picked Claude Haiku 4.5 after seeing that it accepts the code execution tool.

What the project needs is programmatic tool calling, where code that Claude runs in the code execution tool calls the request's other tools. The Models API reports this separately, in the top-level `code_execution` capability. The similarly named `server_tools.code_execution` only says whether the model accepts the tool itself.

| Flag | Claude Haiku 4.5 |
| :-- | :-- |
| `server_tools.code_execution.supported` | `true` |
| `code_execution.supported` | `false` |

So Claude Haiku 4.5 accepts the code execution tool, but its code cannot call the ISBN lookup. The developer should choose a model whose top-level `code_execution.supported` is `true`.